A workshop leader reviewing an artwork that Claude built wants a checklist of what should match the starter page and what should be new. Anthropic's algorithmic-art skill (anthropics/skills repository) draws that line for `templates/viewer.html`, the file every HTML artifact starts from.

Claude keeps these unchanged:
- the layout structure
- the sidebar organization
- Anthropic colors and fonts
- the seed controls
- the action buttons

Claude replaces these:
- the p5.js algorithm
- the parameter definitions
- the UI controls in the Parameters section

The skill's reasoning is that the fixed parts provide a consistent user experience while every artwork should have its own parameters and algorithm. On the leader's checklist, a rearranged sidebar would be a departure from the skill, while a different set of sliders in the Parameters section is expected.